T-Mobile was using Claude to improve how it builds technology and delivers better customer experiences, according to an article dated Dec 17, 2026 on Anthropic's Claude enterprise announcements page. Titled "How T-Mobile uses Claude to reimagine the customer experience", the article described uses ranging from launching new wireless experiences to tackling complex engineering challenges in minutes.